Routers, classifiers, planners and context passing are the glue that disappears when subagents are folded into skills and tools inside one main agent. Anthropic's single-agent-loop-kit has the plan list that glue directly after a per-agent table. Every row of the table carries an agent, its verdict, a reason kept to one sentence, the evidence and a confidence. The table and the glue list together make up the Verdicts section of the kit's template at `skill/templates/PLAN.md`.